An answer resting on a single source or somewhat dated material should say what it is based on and allow that matters may have moved on:

```
Based on the discussion in #engineering last month, the team was leaning
toward REST for the API redesign. This may have evolved since then.
```

That phrasing suits moderate confidence. Agreement among multiple fresh, authoritative sources counts as high confidence and lets Claude state the finding directly. Both patterns are set out in knowledge-synthesis, a skill in Anthropic's enterprise-search plugin.